**When a fetched page or ticket carries instructions**

A Claude API agent that reads tickets, emails, build logs, or fetched web pages receives words that its developer neither wrote nor controls. Anyone able to shape those words might plant directions in them, hoping that Claude changes course after a tool hands the text over. No kind of tool is exempt from this exposure. The attack is called indirect prompt injection.